Kenji's company rule bars web lookups in Cowork tasks and Code tab sessions on managed laptops, but he doesn't want to switch search off for the entire organization.

He can add `disabledBuiltinTools` to the Claude Desktop policy, the settings his device management tool installs on each computer. The key takes a list of tool names written as a string.

On macOS, in the `com.anthropic.claudefordesktop` profile:

```xml
<key>disabledBuiltinTools</key>
<string>["WebSearch"]</string>
```

On Windows, under `HKLM\SOFTWARE\Policies\Claude`:

```reg
"disabledBuiltinTools"="[\"WebSearch\"]"
```

After a member restarts Claude Desktop, Claude can't search the web in Cowork tasks or Code tab sessions on that computer. Kenji should check the value before deploying, because one that Claude Desktop can't read as a list turns off every built-in tool.